### `approved_by_user` in the `"ask"` branch

`approved_by_user(name, input)` is not an SDK function. The developer writes it, and a Python client for Claude Managed Agents calls it when a custom tool call arrives with `evaluated_permission` set to `"ask"`. Its answer becomes the `result` of a `user.tool_confirmation`, and the tool runs only inside `if approved:`. For an unattended run, the answer should be `deny`; allowing every paused call is never correct.

```python
approved = approved_by_user(event.name, event.input)
client.beta.sessions.events.send(
    session.id,
    events=[{
        "type": "user.tool_confirmation",
        "tool_use_id": event.id,
        "result": "allow" if approved else "deny",
    }],
)
if approved:
    ...  # call the tool, send user.custom_tool_result
```